**Two claude-for-legal plugins have no hook configuration**

Two plugins in the `anthropics/claude-for-legal` GitHub repository, a Claude Code plugin marketplace, lack a hook configuration file. This needs no repair, according to the guidance for contributors in the root `CLAUDE.md`: because a plugin is not required to have hooks, the gap is not a bug, and it appears under "Things to leave alone". The file absent from those two plugin directories is `hooks/hooks.json`.